A DevOps engineer wants a short plain-language summary of changes as part of a build job. So far he has been opening an interactive Claude Code session, typing the same request by hand and copying the answer out, which can't happen inside a pipeline.

The `-p` flag fits this need. The command `claude -p "prompt"` runs Claude Code once and exits, and this is how Claude Code ends up in CI jobs, git hooks, and shell loops.

```bash
claude -p "Summarize the changes on this branch in five lines."
```

A real script almost always wants a few more flags around it. `--allowedTools` pre-approves the tools the run may use, `--output-format json` gives a single result object to parse, and `--max-turns` or `--max-budget-usd` puts a cap on the run.